Oscar, a purchasing analyst, watches a browser agent compare suppliers with a price list open in one tab and an order form in another. Some calls in the log do not say which tab they apply to, and he wonders where those calls land.

They land on the active tab. In the Claude Messages API, the inputs of the browser actions `find`, `form_input` and `get_page_text` each have an optional `tab_id`, a string or null. It names the tab to act on and defaults to the active tab when omitted.

This `find` input, for example, searches whichever tab is active:

```json
{"query": "search bar"}
```

Adding a `tab_id` string would direct it to that tab instead. The tab matters for `form_input` in particular, since the element references it targets are scoped to the tab that produced them.